For months, a wrapper function in a chess-coaching app has thrown an exception whenever a colleague tried to upload a file or queue a bulk job in the live workspace. Any script that skips the wrapper skips the rule. Claude Platform on AWS can enforce it in AWS IAM with the lockdown policy used for workspaces handling Zero Data Retention (ZDR) data that must not persist server-side:

```json
{
  "Version": "2012-10-17",
  "Statement": [
    {
      "Effect": "Deny",
      "Action": [
        "aws-external-anthropic:CreateBatchInference",
        "aws-external-anthropic:CreateFile"
      ],
      "Resource": "arn:aws:aws-external-anthropic:us-west-2:123456789012:workspace/wrkspc_01AbCdEf23GhIj"
    }
  ]
}
```

The team substitutes its own region, account ID and `wrkspc_...` workspace ID. Synchronous inference is not denied, but this document grants no permissions, so it must be attached alongside an Allow policy such as `AnthropicInferenceAccess`. Only creation is blocked: the other file and batch actions need their own entries to be denied.